Many people and small businesses cannot obtain legal services, and the gap is growing, according to Anthropic's "Claude for the legal industry" announcement. To help improve affordability and availability, Anthropic said it is working with legal aid and public service organizations, among them the Justice Technology Association and the Free Law Project. Public defenders, nonprofit legal services organizations and legal aid clinics that qualify can access significantly discounted pricing through the Claude for Nonprofits program.